**How to triage a ticket with /ticket-triage**

These steps describe a run of the ticket-triage skill from the customer-support plugin in anthropics/knowledge-work-plugins.

**Submit the issue.** Put the ticket text, customer message or issue description after the command:

```
/ticket-triage User can't connect their SSO — getting a 403 error on the callback URL
```

**Know what Claude is told to read for.** The skill directs Claude to pull out the core problem, the specific symptoms or errors, customer context (account details, plan level, history), urgency signals (is the customer blocked, is this production, how many users are affected) and emotional state (frustrated, confused, matter-of-fact or escalating).

**Review the classification.** Claude is instructed to assign a primary category, optionally a secondary one, a priority from P1 to P4 judged on impact and urgency, and the product area the issue maps to.

**Expect a duplicate check before routing.** The skill has Claude consult whichever sources are available: the support platform for similar open or recently resolved tickets, the knowledge base for known issues or existing documentation, and the project tracker for an existing bug report or feature request. A team or queue is then recommended according to category and complexity.

**Read the assessment.** It begins with a one-line summary, the category, the priority with a brief justification and the product area. Five sections follow: Issue Summary (2–3 sentences), Key Details, Routing Recommendation, Suggested Initial Response and Internal Notes.

**Pick a follow-up.** The skill tells Claude to close by offering to draft a full customer response, search for more context, check the tracker for a known bug, or package an escalation with `/customer-escalation`.